**Design note: what to log when the Claude API rejects a beta**

Our service makes raw HTTP calls to the Claude API and enables experimental (beta) features by naming them in the `anthropic-beta` header. This note sets out which parts of a rejection we record.

**Fields.** An invalid beta name produces a `400` with a JSON body of three top-level keys:

| Path | Content |
| --- | --- |
| `type` | `"error"` |
| `error.type` | `invalid_request_error` |
| `error.message` | text describing the problem |
| `request_id` | an identifier such as `req_011CcnGfC9fELffo2EALu4Wd` |

Because `type` occurs at two levels, the logger reads `error.type` for the category and takes `request_id` from the outer object.

**Keep the whole message.** The text identifies the offending value, as in: "Unexpected value(s) `invalid-beta-name` for the `anthropic-beta` header. Please consult our documentation at platform.claude.com/docs or try again without the header." Since one header can carry several comma-separated names, this is the detail an on-call engineer needs, and we store it untruncated.

**Alert wording.** The alert must not say "typo in beta name". A beta that our organization has no access to also returns `400`, so the status alone cannot separate a misspelling from missing access. The alert reads "beta rejected: check spelling, then access".

**Runbook links.** The alert points to two places. The release notes publish updates to beta features, and https://support.claude.com/ is where Anthropic support handles production issues.